**Minimum versions for runners behind the self-hosted Agent Proxy? I figure an old `claude` would just error out.**

The minimums are Claude Code v2.1.352 and git 2.31. The Claude Code requirement also applies to any `claude` used in wrapper scripts and lifecycle hooks, so check those copies too.

An older build won't warn you. A `claude` without Agent Proxy support disregards the proxy address in its environment variables and raises no error, and its sessions can then connect directly instead of through the proxy. Runners that use Anthropic-managed git also have that feature's own requirements to meet. The self-hosted Agent Proxy is in public beta.